**All fallback models refused: what a non-streaming Claude call returns**

Once the fallback list runs out, your code receives the final refusal exactly as it came. Up to that point each refusal is retried, whether or not a credit token accompanied it. An answered message reports the last request's `usage` and opens with a `fallback` block for every handover. In the PHP SDK, only token-carrying retries get that block, together with a filled `usage.iterations`. This is the non-streaming behavior of the Claude SDKs' beta client-side refusal fallback middleware.